A client that holds its tool answers until the session goes idle can leave part of a job waiting. In Claude Managed Agents (beta), a workflow run (one execution of a program the agent wrote to run many agents) spreads work over threads, and a `running` session can contain a thread that needs a reply from you. Handle custom tool calls straight from the event stream, responding to every `agent.custom_tool_use` the moment it shows up.